Grace, a DevOps engineer, keeps cancelling stray workflow runs. Each time a teammate asks Claude for a pull request review by comment, the repository's Claude workflow starts too.

The cause is a shared phrase. Code Review, Claude's managed review service for GitHub pull requests, responds to `@claude review`. The Claude Code GitHub Action, in interactive mode with its default `@claude` trigger phrase, starts on the same comment. Grace fixes it with two edits:

1. Set the Action's `trigger_phrase` input to a different phrase, such as `@repo-helper`.
2. Replace each `@claude` in the workflow's `if` condition with that new phrase, so that the Action starts on it instead.

Both edits belong to the change. Afterward the team uses the new phrase for the Action and keeps `@claude review` for Code Review.